skills.sh, the registry for discovering and installing agent skills, gives the user a local copy every time a skill is installed. That copy can be edited to fit the user's own codebase, and Vercel's Andrew Qu, who built the registry, said he has watched people do exactly that. Qu described the design intent this way: "you download knowledge that's good by default, and over time it evolves to fit your needs better than the defaults would."